**I was expecting the Zoom Healthcare API to be a big surface with dozens of endpoints. Is it?**

No, it is small. The inventory in the rest-api skill of the Zoom plugin for Claude, published in Anthropic's knowledge-work-plugins repository, counts 3 endpoint operations, 2 path templates and 1 tag for the Zoom Healthcare API. A path template is a URL pattern that may hold a placeholder, and the two here are:

```
/clinical_notes/notes
/clinical_notes/notes/{noteId}
```

All three operations are grouped under the tag `clinicalnotes`. The first path carries one operation, a GET that lists notes. The second carries two, a GET that fetches one note and a PATCH that updates one.